Choosing how to catch a Claude API error with an SDK comes down to one question: had a stream already started? If not, the handler can branch on an error code, an HTTP status or a connection failure. If streaming was under way, the error arrives as an error event, a message inside the stream, and the handler has to inspect `error.type` or the error code value instead. Update to the latest SDK version first, since the documented examples for either case depend on it.